# Decision guide: can I close this Claude Code terminal?

Start by running `/status` in the session and finding the `Session kind` row.

**It reads `interactive`.** This value covers any session that isn't a background one. If you started it with `claude` directly, it belongs to that terminal and ends when the terminal closes. Send it to the background first if the work has to continue.

**It reads `background job · attached` or `background job · unattended`.** You are in a background session, and the suffix only reports whether a terminal is attached. Anything listed in agent view (opened with `claude agents`, in research preview) is a background session either way, so attaching to a row doesn't turn it into an interactive one. Closing the terminal or agent view leaves it working.

**What runs it once the terminal is gone?** The supervisor, a background service that hosts each background session as its own Claude Code process. Claude Code starts it the first time you background a session or open agent view.

**Does it need a separate login?** No. The supervisor and its sessions authenticate with the same stored credentials as your interactive sessions.

**What if something ends the supervisor?** Closing a terminal is safe, but losing the supervisor is a different case. If it stops, for example because its process was ended from outside Claude Code, sessions on macOS and Linux have about a minute. They stop unless a new supervisor connects in that time, so start one from your shell:

```bash
claude agents
```